An organization in Claude for Government can drop out of what tenant usage keys read (the keys that tenant administrators create to read usage and estimated cost across organizations) as a possible side effect of saving a different setting as off. That setting decides whether the organization's own keys can use the Analytics API: in the off state their requests are refused, though the keys remain listed for revocation. It is called **Analytics API** on the **Config** page and defaults to off.